The pact-generator and pact-reviewer agents are two specialized agents in the Swagger Contract Testing plugin from the Claude marketplace. The pact-generator agent creates new Pact consumer tests and provider state handlers, working from existing code, OpenAPI specs or example request/response pairs. The pact-reviewer agent reviews Pact consumer tests and provider verification code, for example when a user wants to audit existing pact tests for best practice violations.